**Q: My understanding is that the sign-up prompt shows up automatically for any listed connector once the OAuth side works. True?**

No, it's off by default. The **Continue with Claude** dialog box, part of the beta feature for signing in with Claude, is what Claude can show when someone adds your connector. It remains disabled for your listing until you ask Anthropic to turn it on, however complete your own implementation is.

Turning it on still doesn't reach everybody. Certain people never get the dialog box, for example members of Claude Enterprise organizations and anyone using the Claude mobile apps. When the prompt is missing, check whether it has been enabled for the listing, then check whether the person falls into one of those groups.